The fund-comparison skill in the Morningstar plugin for Claude compares exactly 2 funds or ETFs. Its method is a structural-first Morningstar analysis, and its first output is a structural snapshot written in Markdown. After that snapshot, the skill supports targeted follow-up analysis, and it can also generate self-contained HTML output.